The backlog ticket has sat untouched for weeks: make the meeting-notes app tell Anthropic which client company each Claude API request is for. Nobody wants to write it by hand.

The feature is user profiles, one per end customer, and Claude Code can add the code. The Claude API skill bundled with Claude Code has a `user-profiles` subcommand. With the organization and credentials for user profiles in place, run `claude update`, then open Claude Code in the repository that builds the requests and enter:

```text
/claude-api user-profiles
```

The subcommand proposes a plan and edits code after the team approves it. It also asks before sending API requests to test its changes. An engineer should review the result. The new code sends no IDs until someone turns on the setting that the subcommand names in its final report.